**Sharing permissions for Claude artifacts**

Claude artifacts, the outputs created with Claude, are private until shared. For designs, decks, and docs, which are paid-plan experiences, the person sharing adds people by name or email and chooses what each one can do: view, comment, or edit. Docs are the exception, since they offer only view and edit. Every recipient needs a Claude account to open the artifact. On Team and Enterprise plans, links stay inside the organization by default.